"There's no company-wide entry, so my script must be broken," Tobias told a colleague. He administers Claude Enterprise for a logistics company, and his report on an organization-owned Plugin showed two team entries and nothing for everyone else.

His script is working. In the Plugins API, which is available to Claude Enterprise organizations only, `GET /v1/organizations/plugins/{plugin_id}/installation_settings` returns two kinds of entry: the Plugin's own organization-wide setting, and the setting that each RBAC (role-based access control) Group holds for itself. The organization-wide setting is absent while the Plugin inherits its marketplace's default.

Tobias should read a list with only `rbac_group` targets as a sign that the Plugin has no organization-wide setting of its own and follows the marketplace default. His report can label that case as inherited instead of raising an error.